`take_finished` and `add_results` are the two pieces of Anthropic's Python async tool loop (Claude Messages API) that must change before the loop can send progress updates on background calls. `take_finished` waits for and collects results, but it handles only calls that finish, so it has to handle new output too. `add_results` stores results in `messages`, and it has to distinguish a call's first running result from a progress update, even though `status` is identical in both. When it skips an update, keep that output and send no request.